**What's the claimed payoff of AfterShip Channels for TikTok Shop?**

The Claude marketplace listing for the plugin states the benefit in one sentence: "Get more done across your selling channels with less manual work and fewer tool switches." The promise has two parts, a reduction in tasks done by hand and a reduction in moving from one tool to another, and it applies across the channels a seller uses. This is the listing's own claim about AfterShip Channels for TikTok Shop, and the listing gives no figures or measurements alongside it.